**Worked example: reading a Claude Code setup that sets `CLAUDE_CODE_USE_VERTEX`**

A developer joins a team whose environment sets `CLAUDE_CODE_USE_VERTEX`. That variable means Claude Code runs on Google Cloud's Agent Platform, the provider named Google Cloud (Google managed). Her first week goes as follows.

She asks Claude to search the web while using Haiku 4.5, and the search works. This provider supports web search with Opus 4, Sonnet 4, Haiku 4.5, and later models.

Next she tries fast mode. It is supported for Opus 5.6 and Fable 5.2 in the global region and the US and EU multi-regions. Her session uses Opus 5.6 in the EU multi-region, so it qualifies, although it would run at standard speed if Agent Platform refused fast mode.

For a recurring task she reaches for `/schedule`, which requires a Claude subscription. The replacement is `/loop`, and that holds on Amazon Bedrock, Claude Platform on AWS, Google Cloud (Anthropic managed), and Microsoft Foundry as well.

She then notes the other gaps: all subscription-only features, Advisor, Channels, the analytics dashboard, server-managed settings, `/design-sync`, and `/import`.

Zero Data Retention on this provider is subject to the team's Google Cloud agreement, just as it follows the AWS agreement on Amazon Bedrock and the Azure agreement on Microsoft Foundry. Elsewhere it is available on request from an Anthropic account representative on Google Cloud (Anthropic managed), to qualified accounts on the Anthropic Console and Claude Platform on AWS, and to qualified Enterprise accounts on a subscription.